Before sending her first pull request, Amara wants to install what the project needs, confirm that the types are sound, tidy her code style and see the tests pass. She is working on the Claude Code base action, the GitHub Action in the `base-action` directory of anthropics/claude-code-action that runs Claude Code within GitHub workflows.

The action's CLAUDE.md lists five development commands, all run with Bun:

```
bun install            # install dependencies
bun run typecheck      # build/type check
bun run format         # format code
bun run format:check   # check formatting
bun test               # run tests
```

Amara begins with `bun install` to get the dependencies. Two of the commands concern style: `bun run format` formats the code, while `bun run format:check` checks the formatting. The build and type check is `bun run typecheck`, and `bun test` runs the tests.